A recipe-video studio registered a callback URL and is waiting to be told when its agent finishes captioning 250 clips. The call never comes.

The captioning job is a dynamic workflow run in Claude Managed Agents (beta), and its `workflow_run.*` events have no webhooks. They appear on the primary thread's stream, and listing the session's events returns them too. The studio can keep the stream open or list events periodically.

These events are how a client follows a run, because neither the workflow itself nor the agent's calls that start and manage runs are shown. `workflow_run.created` supplies the `workflow_run_id` and the declared `phases`. `workflow_run.phase_started` and `workflow_run.phase_ended` mark progress. `workflow_run.status_ended` is always the run's last status event, and its `result.type` is `completed`, `error` or `stopped`.